A product manager at a subtitle-translation service hears that bigger Claude models run at a lighter setting often cost less. She asks the developer to switch production over today without testing.

The pattern she heard about is "stronger model at lower effort", where effort is the Claude setting that runs from low to high. It arises because a stronger model tends to spend fewer tokens on the same task. It also has a scope: it was measured at list prices on ordinary-sized tasks, and it is benchmark-dependent. The subtitle workload may or may not behave the same way.

The developer should verify it on the service's own eval. A staircase walk does this: it lays out model tiers against effort levels, starts at the strongest in-grid tier at low effort, and measures cells against a quality floor fixed in advance.